A QA engineer, Kwame, is building the program that carries out on-screen actions requested by Claude on a test desktop. Before he starts, he wants a complete checklist so that no action arrives without a handler.

The Claude beta Messages API gives the list through `BetaComputerToolUseBlock`, a union with 17 member block types, one per computer action. Grouped by purpose, they are:

- Keyboard: key, hold key, type.
- Pointer: cursor position, mouse move, left mouse down, left mouse up.
- Clicks: left click, left click drag, right click, middle click, double click, triple click.
- Others: scroll, wait, screenshot, zoom.

Each type name follows one pattern, as in `BetaComputerHoldKeyToolUseBlock`, `BetaComputerLeftClickDragToolUseBlock` and `BetaComputerZoomToolUseBlock`. Kwame writes 17 handlers to cover the whole union.